# Case Study: Checking on a Support Agent's First Week

A software company ran a Claude Managed Agents agent that drafted answers for its support staff. The agent worked in a self-hosted sandbox and searched the web. After a week, the lead engineer had three questions, and features released on August 19, 2026 applied to each.

*Where did the time and money go?* She opened a session in the Claude Console. The redesigned session viewer grouped the transcript by model request and offered a timeline minimap. In the Inspector panel she read the session's details and cost, then its per-tool statistics, which showed heavy use of `web_fetch`. Raw events, mounted resources, and per-thread activity were in the same panel.

*Could the web tools be narrowed?* The agent's tools came from `agent_toolset_20260401`, whose `configs` array holds an entry for each tool. The release let the `web_search` and `web_fetch` entries carry `allowed_domains` or `blocked_domains`. She wanted to exclude one outdated forum and leave the rest of the web open, so she chose `blocked_domains` and set it on both entries. She also set `max_content_tokens`, which `web_fetch` accepted. The option particular to `web_search` was `user_location`, which she skipped.

*Could the agent keep notes?* Memory stores had become attachable to sessions in self-hosted sandboxes. The company's worker used the TypeScript SDK, and the Python and Go workers had the same behavior: every attached store was downloaded into the sandbox at its `mount_path`, and the agent's edits were synced back to the store. She attached one store for product quirks and looked under mounted resources in the Inspector on the next run.